**Our SSH hosts all pass Claude Desktop's policy check, so I can tell my team the full policy is enforced there, can't I?**

No, a pass doesn't show that. The check in Claude Desktop 3.6556.1 or later is Claude Code's own report from the host, not proof. It passes the moment Claude Code lists a single deny or ask rule sent with your policy as managed policy. That holds even when the host's own managed settings happen to supply that same rule, or when they replace other parts of your organization's policy. A failure isn't an enforcement mechanism either: a failed check blocks nothing, and the session continues.